**Q: I'm writing a client that only talks to registry.modelcontextprotocol.io. Where do I get the OpenAPI description for exactly what that host serves?**

Download it from the host itself:

```
https://registry.modelcontextprotocol.io/openapi.yaml
```

That spec describes the Official MCP Registry API, the REST API served at `https://registry.modelcontextprotocol.io`. Keep it distinct from the "MCP Registry API", a term for any API that implements the OpenAPI spec defined by the MCP Registry, including those offered by third-party services. The Official MCP Registry API is a superset of the MCP Registry API, so the spec at the address above is the one that matches your target. Because the MCP Registry is still in preview, breaking changes or data resets may occur before general availability.